An agent session at a flower wholesaler called the wrong inventory tool, and the automation lead wants to read why. He opens the session transcript expecting the reasoning behind the choice, along with the tool descriptions that the agent was given.

Session transcripts from the Claude Compliance API answer a narrower question: what was asked, what was answered and which tools ran. They carry user prompts, assistant responses and tool activity only. Thinking blocks, which hold the model's reasoning, are never included. Tool definitions and MCP server configuration are also left out, both for local sessions (on users' machines) and for remote sessions (in the cloud).

He can use the transcript to trace the tool activity in the session and the prompts around it. To see how each tool was defined or how an MCP server was configured, he needs the team's own configuration records.